**Q: My audit script treats null as false. It reports that `keyless_sign_in_enabled` went from off to off, which makes no sense. What's wrong?**

The null handling is backwards for this setting. In a `ClaudeOrganizationSettingsUpdated` activity returned by the Claude API's `GET /v1/compliance/activities`, the `keyless_sign_in_enabled` update tracks the setting that allows members to use the API without an API key, by signing in to an app. A null `previous_value` means the organization had never set it, and in that state keyless sign-in was on.

```json
{
  "type": "keyless_sign_in_enabled",
  "previous_value": null,
  "current_value": false
}
```

Read this entry as a real change: keyless sign-in was on beforehand and was turned off.